**Givebutter app for Claude: donations and campaign performance**

The Givebutter app for Claude connects Claude to an account on Givebutter, a fundraising and donor management platform. According to its Claude marketplace listing, the app can look up donations, transactions and payout activity across a nonprofit's campaigns. It can also check how an individual campaign, event or fundraising page is performing. Both kinds of lookup happen in conversation with Claude.